Low adaptation effort was a key factor when Fundamental Research Labs chose a model for its spreadsheet tool Shortcut. In tests of multiple providers against the lab's benchmark pipeline, other models took rounds of prompt engineering and benchmarking to work around their particular behavior; swapping in Opus took none. "There's very little Claude-specific prompting we have to do," said Shortcut lead Nico Christie, quoted in Anthropic's case study on Opus 4.6. The outcome was that Shortcut put only one model into production: Claude.